A team that is tired of approval prompts in Claude Code does not need to skip permissions altogether. Allowing frequently used safe commands in advance cuts the prompts and leaves an allowlist that can be audited. Rules accept full wildcards, for example `"Edit(/docs/**)"` or `"Bash(bun run *)"`, and they can be shared by checking them into `.claude/settings.json`. The recommended command for building this allowlist is `/permissions`.